An architecture firm's renovation assistant collapses each project discussion into a summary when a design phase closes. It uses Claude Opus 5.5 on Microsoft Foundry (hosted on Azure), and a ticket now proposes moving to Claude Opus 5.6.

The summaries come from on-demand compaction, the beta in which a Messages API request carrying `"compaction": {"type": "summarize"}` and the `compact-2026-09-04` header returns a signed `compaction` block. Claude Opus 5.6 is not listed for that feature on Microsoft Foundry (hosted on Azure). The Opus models listed there are Claude Opus 5.5, Claude Opus 5 and Claude Opus 4.8.

Claude Opus 5.6 does support on-demand compaction on Microsoft Foundry (hosted on Anthropic), on Claude Models on Google Cloud (Anthropic managed) and on Claude Models on Google Cloud (Google managed). The firm can stay on Claude Opus 5.5 where it is, or pair the model change with a move to one of those offerings.